The `morning-plant-pulse` skill in Claude for Manufacturing ships with a compute engine that performs its join step and its report step, so that every run computes the same numbers the same way:

```
python3 -I <this skill's folder>/scripts/pulse_compute.py --exports <export folder> \
  --out pulse-output [--day YYYY-MM-DD] [--profile <profile_path>] [--rates <rates_path>]
```

If the engine cannot run because there is no code execution, or if it exits non-zero, Claude does the two steps as written, through the `data-consolidate` and `daily-production-report` skills. Claude says which happened and never mixes the two.